Sam leaves a coding session running on his home workstation and wants to follow it from a browser elsewhere. He assumes this copies his project to a machine in a data center and runs it there in a sandbox.

Claude Code Remote Control works differently from a cloud session. The web interface connects to a Claude Code process on Sam's local machine, so all code execution and file access stay on the workstation. No cloud VMs (virtual machines) and no sandboxing are involved. Some data does leave the machine: session traffic travels through the Anthropic API over TLS, and while connected, the session transcript is stored on Anthropic servers so the conversation syncs across devices. Sam's commands run at home, while the transcript is held by Anthropic during the connection.